When a step for fixing a wrong MCP tunnel domain or ID in Claude Enterprise gives nothing specific for Argo CD, `kubectl apply` or Kustomize, the instructions to use are the Helm ones. Those are written for `values.yaml` and for an install called `mcp-tunnel`, so an install named differently substitutes its own name throughout, including on linked pages. On Docker Compose, the working location for commands is the deployment directory of the install. An individual step can override any of these defaults.